**Checking a session's state after a plugin reload (TypeScript Agent SDK)**

Once plugins are reloaded, an application can learn what the session now contains and how many loading errors occurred from the return value of `reloadPlugins()`. The error total is `error_count`, and the loaded plugins are in `plugins`. Commands arrive in `commands`, shaped like the output of `supportedCommands()`. Subagents arrive in `agents`, shaped like `supportedAgents()`, and MCP server status arrives in `mcpServers`, shaped like `mcpServerStatus()`. The TypeScript Agent SDK calls this type `SDKControlReloadPluginsResponse`.